**Leading and lagging indicators for continuous evals**

Continuous evals for Claude Code, a suite of graded tasks run in CI, are measured with leading and lagging indicators. There are two leading ones: the eval pass rate over time, which the suite reports on every run, and how long a production incident takes to become a permanent eval. The lagging indicator compares regressions caught in CI with regressions found in production, derived from the incident tracker. Claude Academy's AI-native SDLC playbook defines these measures.